**Reference card: what a Ruby stream object from the Claude API exposes**

Calling `client.messages.stream` in the Anthropic Ruby SDK returns a stream object, which delivers Claude's response piece by piece. It can be read in three ways.

| Reader | What it provides | Condition |
|---|---|---|
| `stream.text` | Pieces of text | Use it before the stream is consumed; afterwards it yields nothing |
| `stream.each` | Raw events plus the SDK's helper events | For tool input, iterate a new stream created with `tools:` |
| `stream.accumulated_message` | The final message | Waits for the end of the stream |

**Tool input.** Tool input is the set of arguments Claude supplies when it calls a tool. It turns up in two places on the card above. During `stream.each` it arrives in fragments: every `Anthropic::Streaming::InputJsonEvent` holds one piece in `partial_json`. In the final message it is parsed and sits in the `:tool_use` blocks of `stream.accumulated_message.content`.

Because `stream.each` mixes several kinds of event, a class check picks out the fragments. Below, `tools` holds your tool definitions:

```ruby
stream = client.messages.stream(
  model: :"claude-opus-5-6",
  max_tokens: 64000,
  tools: tools,
  messages: [{ role: "user", content: "Look up tomorrow's ferry times" }]
)

stream.each do |event|
  print(event.partial_json) if event.is_a?(Anthropic::Streaming::InputJsonEvent)
end
```

**Beta variant.** A request that uses beta features goes through `client.beta.messages.stream`, with the betas listed in a `betas: [...]` array. Its helpers match those of the non-beta method, so code written around `text` or `accumulated_message` reads the same on either stream.